**Q: Does `claude plugin validate` catch TypeScript type errors in my hooks? And will it fail my build?**

It checks types, but it fails on them only when you ask. Claude Code 2.1.323 (November 12, 2026) added type checking of a plugin's TypeScript hooks module to `claude plugin validate`. Each finding from that check is reported as a warning, so a plain run shows the problem without failing on it. Add the `--strict` flag to make validation fail on such a finding:

```bash
claude plugin validate --strict
```

Use the plain command when you want to see the type findings while you work, and use `--strict` in a build where a type problem in the hooks module should stop the run.